**`Ctrl+S` prompt stash in background sessions (Claude Code v2.1.257)**

`Ctrl+S` inside an opened Claude Code background session stashes a prompt, setting it aside, and later restores it. Version 2.1.257 began keeping the stash with the session, so `Ctrl+S` brought the prompt back after the session's process had been stopped and started again. Before that release, the stash existed only in the running process. It was lost when the session idled long enough for its process to stop, or when the session was stopped and then reopened. Background sessions are opened from agent view, which is in research preview.